The rollback plan at a music festival organizer is one line long: if taking the artist-booking add-on away from Claude in Slack causes trouble, the script puts the ID back. That add-on is limited to a group of members, which breaks the plan.

The Claude Tag API (beta, Claude Enterprise organizations only) refuses to add a plugin to a Bundle, the object that gives Claude tools in Slack, unless the plugin meets the conditions for adding plugins. Some plugins that were removed can't be added back through the API, and one limited to a group of members is such a case. Organizations with restricted changes face a wider limit: they might be unable to add back any removed plugin.

Before sending a list without the booking plugin's ID, the developer should check those conditions and assume the removal can be hard to undo.